The cache re-check in a model × effort walk, the search that tries a Claude app across model tiers and effort levels, protects each cost figure from being misread. Any lever change, whether a new model or a new effort level, can silently invalidate a prompt cache that was healthy a moment earlier. The resulting cost regression looks like model behavior. Verifying cache health after every step of the walk, and not only at setup, determines whether the number can be trusted.